Enterprise Frontier Safeguards (EFS) on Amazon Bedrock may not match Anthropic's EFS guide in every respect while the beta runs. Some controls, along with data retention, can differ on Bedrock from what the guide describes. AWS, which also handles access and setup for EFS on this platform, is the party to ask for details.